**Decision guide: which part of an Anthropic SDK repository answers your question**

The Anthropic SDKs for the Claude API live in per-language GitHub repositories. Two things in them settle common questions: the runnable programs under `examples/` and the major-version upgrade guide.

| Your question | Where to look |
| --- | --- |
| How is this call written in my language? | `examples/` in that language's SDK repository |
| How do I take the Python SDK package from 0.x to 1.x? | `MIGRATION.md` in `anthropics/anthropic-sdk-python` |
| My upgrade notes contradict the repository's upgrade guide. Which is right? | The repository guide |
| Does the Rust SDK have sample programs? | Yes, under `examples/` in `anthropic-sdk-rust` |
| Does the Rust SDK have refusal-fallback / `fallbacks` samples? | No, that repository lacks them |

**When the question is syntax.** Use the examples written for your language. A Ruby developer reads `anthropic-sdk-ruby`, and a Go developer reads `anthropic-sdk-go`. Converting a program from a different language's SDK is the option to avoid, since your own repository's programs give the exact form.

**When the question is a package upgrade.** An upgrade guide lists what changes when the SDK package itself crosses a major version, and that list is authoritative. Any other upgrade document yields to it in a conflict. For Python 0.x to 1.x, the address is `https://github.com/anthropics/anthropic-sdk-python/blob/main/MIGRATION.md`.

**When the language is Rust.** The examples directory is there and its programs run. The gap to know about is refusal fallback, whose examples appear in the Python, TypeScript, Java, Go, Ruby, C# and PHP repositories only.